# Design note: what an approval does and does not cover

In the beta browser toolset (`browser_toolset_20260801`) of the Anthropic TypeScript SDK, `confirm(ctx)` is the callback that approves or refuses each call before it reaches the driver. An approval design has to account for where its information comes from and what can change afterward.

**The URL is a report, not a live reading.** `ctx.tabURL` holds the target tab's URL from the driver's last `browserState` report. The driver therefore has to mark exactly one tab `active`, truthfully, and honor `tab_id` in every member that accepts it. Otherwise the approver may be shown one tab while the action happens in another. The rule is enforced for `new_tab`: the call fails unless the new tab is the only active one.

**The page can move.** Even an honest report ages. If the page has navigated since, the approved call runs wherever the tab is at that moment.

**A missing URL means unknown.** On the first call, or for a tab absent from the report, `ctx.tabURL` is `undefined`. Treating that as an empty tab would be wrong. If approvals are remembered per site, ask again whenever the URL is missing or has no host, as with `about:blank` or a browser error page.

**Later code is unchecked.** A driver can override `execute(ctx, name, input)` and call `super.execute(...)` to run code around every call, or omit `super` to forward all calls to a remote browser. That method runs after the URL and file policies and after `confirm`. An input rewritten there is not checked by anything, so what runs can differ from what the person approved.